**Add Session Resource (Claude API, beta)**

Add Session Resource is a beta endpoint of the Claude API for Managed Agents sessions. It is called with the HTTP method `POST` at this path:

```
POST /v1/sessions/{session_id}/resources
```

The call adds a resource to one session. Which session receives it is decided by `session_id`, a string path parameter that replaces the `{session_id}` placeholder in the URL. The resource itself is described in the JSON request body, where `type` is `"file"` and `file_id` names a previously uploaded file.